Every new session that a fintech startup's lead developer opens at claude.ai/code sits on the setup step for a long while. Some eventually die with a generic container error before the setup script has finished, and nothing points to a specific broken command.

These symptoms suggest a time problem. In a Claude Code cloud environment, the setup script has a budget of roughly five minutes for building the environment cache. When new cloud sessions stall on the setup script step, or fail with a generic container error before the script ends, the script is likely running past that budget.

Her fix is to trim the script until it reliably finishes in under five minutes. She can run independent installs in parallel, move the largest downloads into a SessionStart hook that launches them in the background, and remove long retry sleeps.